**Q: I've got dozens of open deals in HubSpot. What does the `crm-autopilot` skill look at to relate an email or a meeting to one of them?**

Two things on the deal are relevant. The `crm-autopilot` skill, from Anthropic's Small Business plugin, reads the HubSpot deal field `dealname` and uses it for a fuzzy match, meaning an approximate rather than exact comparison, against the topic of the email or meeting. It also displays `dealname` to you. Separately, the skill reads the deal's associated contacts, which it uses to determine whether the participants in a recent email or meeting are on that deal.